# Privilege and Waiver in Chronology Work

A litigation chronology is assembled from documents, and the documents are frequently privileged. The `/chronology` skill, part of the litigation-legal plugin in Anthropic's claude-for-legal repository, names four kinds of privilege that commonly attach to them: attorney-client, work product, common interest and joint defense. According to the skill, in-house matter files are often privileged by default. It adds that eDiscovery productions often hold privileged or unreviewed material, and it singles out rolling productions and common-interest productions.

The concern arises when content leaves a privileged document and enters a chronology that is later shared. The skill says this can risk waiver. Whether it does depends on who receives the chronology and under what doctrine, since common-interest, joint-defense, Kovel and work-product protections may apply. The skill describes waiver analysis as fact-specific and directs the user to get counsel sign-off before distributing.

These points are the background to Step 0 of the workflow, a privilege gate that runs first on every use. Claude is instructed to extract nothing until the user chooses a privilege posture, meaning a statement of how the documents have been screened. The opening question reads: "Before I extract: how have the sources been privilege-screened?" Three answers are offered. Posture A means all sources are cleared, posture B means they are mixed or not yet screened, and posture C aborts the run, pausing the skill until the user screens the documents and runs it again.

The skill also explains why it stops the workflow instead of displaying a caution. In its words, "a warning gets read once and forgotten." A gate puts the posture decision into the record. Each chronology file then carries its own provenance, and a person who reads it later can tell whether its entries were derived from privilege-screened material.